**Getting a binding answer on an MCP dispute**

A contributor who needs a ruling in the Model Context Protocol (MCP) project begins by writing down what is being decided, which options were considered and where people disagree. That record goes, together with a clear request, to the role responsible for the type of issue. Three responses are possible: binding guidance, a request for more information, or a handoff to the next level. The project calls this escalating, and the role that responds is the escalation authority.